A context window of 1000000 tokens and an output limit of 128000 tokens are the figures the Claude Models API gives, as `max_input_tokens` and `max_tokens`, for one particular model. That model supports thinking of the `adaptive` type, while `thinking.types.enabled.supported` is `false`. Image input, structured outputs and effort, including levels `low` and `max`, are all flagged as supported. The entry belongs to Claude Opus 4.8, and these fields come from its response:

```json
{
  "id": "claude-opus-4-8",
  "display_name": "Claude Opus 4.8",
  "max_input_tokens": 1000000,
  "max_tokens": 128000
}
```